**Design note: automating a browser, a simulator or a Mac with Claude Code**

This note covers a workflow in which Claude Code drives a user interface, either through an MCP server such as Playwright or through computer use, where Claude operates the apps you allow.

**Allow rules have a limit in auto mode.** Auto mode runs a safety check on actions. Claude Code 2.1.340 (December 8, 2026) changed it to block browser and simulator actions from MCP servers when that check flags them. The block holds even if a rule allows the action. The workflow therefore has to tolerate a blocked Playwright click and cannot treat a rule as a promise that the click will run.

**The built-in check is ending.** One day earlier, version 2.1.339 (December 7, 2026) added a warning that auto mode's built-in safety check is ending and that a server-side check replaces it. The warning appears in sessions that connect to Anthropic directly or through a gateway and don't get the server-side check. A second warning, also for sessions that connect directly or through a gateway, describes what will change for hooks that edit tool input once the built-in check ends. Owners of such hooks should read it.

**Computer use can share the Mac.** On macOS 15 or later, version 2.1.340 changed computer use to work in the background, so a person can keep using the Mac while Claude works. To return to the earlier behavior, open `/config` and change "How Claude uses the apps you allow".